A comic-book scripting app in Python treats any unusually short reply as a sign that the model said no, and it misfires whenever a panel caption is legitimately brief. The developer wants a dependable signal, plus a reason to record.

The Messages API provides both. When Claude Opus 5.6's safety classifiers decline a request, the response has `stop_reason: "refusal"`, and the refusal category is in `stop_details.category`:

```python
response = client.messages.create(...)

if response.stop_reason == "refusal":
    category = response.stop_details.category
    print(category)
```

The length check can be deleted, because the stop reason marks the refusal directly. If the app is later ported, the category field is spelled differently: `stopDetails.category` in Java and PHP, and `StopDetails.Category` in C# and Go.